**Keeping model credentials off developer laptops**

An organization may want its developers to use Claude Code with Claude models on Amazon Bedrock without placing model credentials on each developer's machine. One arrangement puts a private HTTPS endpoint inside the company network, has developers log in through the company's identity provider, and lets an IAM role attached to that endpoint make the Bedrock calls. The product that fills this position is Claude apps gateway, and its AWS example deployment is set up in this way.